`client.messages.create` in the Anthropic Python SDK sends a computer use request when the `computer_toolset_20260801` toolset is listed in `tools`. A minimal version builds the client, picks `claude-opus-5-6`, sets `max_tokens` to 1024 and supplies one user message describing a desktop task:

```python
client = anthropic.Anthropic()

response = client.messages.create(
    model="claude-opus-5-6",
    max_tokens=1024,
    tools=[{"type": "computer_toolset_20260801"}],
    messages=[{"role": "user", "content": "Save a picture of a cat to my desktop."}],
)
print(response)
```

No beta header is needed. Any desktop actions in the response are run by the application in its own environment.